**Giving a Ruby MCP tool its name, title and description**

A weather alerts tool in a Ruby Model Context Protocol server needs an identifier ("get_alerts"), a title ("Get Weather Alerts") and a sentence on what it does. With the `mcp` gem these values are written directly in the class body of an `MCP::Tool` subclass:

```ruby
class GetAlerts < MCP::Tool
  tool_name "get_alerts"
  title "Get Weather Alerts"
  description "Get weather alerts for a US state."
end
```

Hints for hosts and the accepted arguments are declared at class level too, through `annotations` and `input_schema`.